**Why extra graders are a poor fit for a support or tutoring agent**

Having other agents re-solve, vote on, audit or check a reply means paying for those passes on every single answer, which multiplies the cost. That is why a Claude Managed Agents (beta) tutoring solver, support agent or document Q&A agent should produce its answers on its own, however heavily accuracy is stressed. A checker that is explicitly requested can still be built, with its added per-answer cost stated. The design to leave out by default is a multiagent roster of checkers on an agent that handles one question at a time.